**On our team one person decides how many eval cases to write for our Claude API feature, and whoever runs the harness picks the repeats afterwards. Any problem with that?**

There is: those two decisions belong in one budget, made when the set is sized. Cases and reps (repeated runs of each case) both reduce the same noise. For a pass rate, the noise floor is roughly `1/sqrt(n·R)`, with n cases and R reps, so neither number can be judged without the other. If more precision is needed, adding reps is the cheapest lever, and a paired design gets more out of each one. Adding cases is the next step up in cost.